Claude Code and similar agentic coding tools were, in Anthropic's view, fundamentally changing how Y Combinator startups build and scale. The company made this argument in its November 17, 2025 article "How three YC startups built their companies with Claude Code." It claimed that founders could now ship products directly from the terminal, that development cycles were compressing from weeks to hours, and that even non-technical founders could compete with established players from day one.